**Q: Why does the Excel add-in show fewer models than Claude.ai? Is my install broken?**

A shorter list doesn't by itself mean a broken install, and two things can explain it. First, Claude for M365, which includes Claude for Excel, offers a curated subset of Claude models: those that work best for Office tasks. The add-in's list can therefore be shorter than the one in Claude.ai.

Second, your organization's model access settings also apply, and a model appears only if your role permits it. The article "Manage model access for your organization" explains how those settings interact with each product.

If you connect through Amazon Bedrock, Google Cloud Vertex AI, Microsoft Foundry, or an LLM gateway, that platform and your admin's configuration determine the models instead.